A contractor's assistant fills out rebate forms on energy company websites, attaches photos, and presses submit. Its developer has begun writing a wrapper that inspects each action Claude requests, one `if` statement at a time.

Part of that wrapper already exists in the browser toolset, a beta class in Anthropic's Python and TypeScript SDKs. Of its six safety steps, the SDK applies three through the policies and the callable that the developer passes:

- A URL policy (`url_policy`, or `urlPolicy` in TypeScript) refuses every `navigate` URL the task doesn't need.
- Uploads and downloads are confined, or uploads are left off.
- Consequential members, the toolset actions with real effects, are gated with the `confirm` callable.

The SDK runs these checks as configured and sends each call that passes to the driver. Request interception, container egress policy, and host isolation remain with the driver and deployment.